A sports newsletter generator offers editors a menu of Claude models. The developer wants to add a toggle that trims irrelevant internet results before the model reads them, and needs to know for which menu entries to show it.

The toggle maps to dynamic filtering in the Claude web search tool, where Claude writes and runs code that filters search results before they reach the context window. It comes with tool versions `web_search_20260209` and later. On the model side, it is available with Claude 4.6 and later models and with Claude Mythos Preview.

Entries such as `claude-opus-4-6`, `claude-sonnet-4-6` and `claude-opus-5-6` can show the toggle. The older `claude-opus-4-5-20251101` and `claude-haiku-4-5-20251001` support web search but predate 4.6, so the toggle stays hidden for them. Any model without programmatic tool calling needs `"allowed_callers": ["direct"]` on the newer tool versions, or the API returns a 400 error.